`adspirer-paid-social` is one of the six skills in the Adspirer Social Ads plugin for Claude. It plans and coordinates Meta and TikTok advertising through Adspirer. The plugin's listing names three kinds of use for it: paid-social strategy, campaign planning, and tasks that span reporting, creative and optimization.